**My laptop still has Node 18 on it. That should be fine for trying out the Claude Financial Data Analyst, shouldn't it?**

No, you'll need to upgrade first. The Claude Financial Data Analyst quickstart from Anthropic's claude-quickstarts repository lists Node.js 20 or later as a prerequisite. That minimum comes from a dependency: version 1 of `@anthropic-ai/sdk`, the Anthropic TypeScript SDK used in the app's backend, requires it. The other prerequisite is a Claude API key, which the app needs for its Claude integration. If you don't have a key yet, the repository's main README says you can sign up for free at console.anthropic.com.